**Q: I have a login to our company's Claude Console and want to add a teammate, but I'm not an Admin. Can any member send invites?**

No. In a Claude Console organization, only organization Admins can manage members and invitations. Sending a new invitation and revoking a pending one both fall under that rule, so a member without the Admin role can't do either.

Ask one of your organization's Admins to add your teammate. The Admin logs in, opens the Members page at platform.claude.com/settings/members, clicks "+ Invite", enters the teammate's email address, picks a role from the drop-down, and clicks "Send Invites." The Claude Help Center article "Claude Console roles and permissions" has more on Console roles.